Read `status` from the create response when a Claude Managed Agents session is seeded with a non-empty `initial_events` array (events sent at creation). Such a session is created directly in `running` and never passes through `idle`, so code that waits for an `idle -> running` transition waits forever. With the Python SDK:

```python
session = client.beta.sessions.create(
    agent=AGENT_ID,
    environment_id=ENVIRONMENT_ID,
    initial_events=[
        {"type": "user.message", "content": [{"type": "text", "text": "Fix the failing tests."}]},
    ],
)
print(session.status)
```